**Scope of a pause: Resumable Messages and the Message Batches API**

Resumable Messages lets a single request in a Claude Message Batch pause before Claude has finished its turn. The feature is in beta and uses the `resumption-2026-10-08` header. A pause belongs to that one request, and the batch that contains it does not pause. The unfinished turn continues in a later batch, where the developer submits a request that resumes it.